The developer of a radio station's playlist assistant wants a short explanation shown to producers for each way a function lookup can break, and has guessed that slowness will get its own code.

The Claude API defines four `error_code` values for the tool search tool. They arrive in HTTP 200 responses, inside content of type `tool_search_tool_result_error`:

* `invalid_tool_input`: the search input was invalid, such as a malformed regex or a pattern longer than 200 characters.
* `unavailable`: the search couldn't run, for example because of a timeout or an unavailable service.
* `too_many_requests`: the rate limit for tool search operations was exceeded.
* `execution_time_exceeded`: defined, but tool search does not return it.

The guess about slowness is therefore wrong. A timeout is reported as `unavailable`, so the wording for that code has to cover both a timed-out search and a service outage.